**Replying to calls that were never executed**

Two situations make the orchestrator loop skip execution in Anthropic's Python orchestration mode example for the Claude API: the response ended at `max_tokens`, or the tool name is neither `Workflow` nor `bash`. Skipped calls still receive an answer, an error string with the error flag raised. Those answers sit beside any real outputs in one user message, each as a `tool_result` whose `tool_use_id` matches the call's `id`.

```python
case _ if response.stop_reason == "max_tokens":
    output, is_error = "cut off at max_tokens, so not run", True
case _:
    output, is_error = f"unknown tool: {block.name}", True
# after all blocks:
self.messages.append({"role": "user", "content": tool_results})
```